A support engineer knows the Slack ID of a single room used by the billing team and wants to check whether Claude has been connected to it, without paging through hundreds of others. List Slack Channels in Anthropic's beta Organization API can act as a lookup:

```
GET /v1/organizations/claude_tag/slack_channels
```

The endpoint normally lists the channels of one Slack workspace that are set up for Claude Tag. When he passes `slack_channel_id` as well, it finds one channel by its Slack identifiers. The response's `data` field then contains that channel. If the channel is not set up, `data` comes back empty, which answers his question just as directly. The paging parameters `limit` and `page` are ignored in this mode, so sending them changes nothing.